# Worked example: inspecting a Workspace on Google Cloud (Anthropic managed)

An engineer reaches Claude through Google Cloud (Anthropic managed) and is filling in a team inventory sheet for one Workspace. Get Workspace supplies the details. On this platform the request goes to `claude.googleapis.com`, with the project and the Workspace ID both in the path:

```bash
curl https://claude.googleapis.com/v1/projects/$ANTHROPIC_GOOGLE_CLOUD_PROJECT/locations/global/claudeOrganization/invoke/v1/organizations/workspaces/$WORKSPACE_ID \
    -H 'anthropic-version: 2026-10-21' \
    -H "Authorization: Bearer $(gcloud auth application-default print-access-token)"
```

The shell first runs `gcloud auth application-default print-access-token` and places its output in the bearer header. Suppose the reply matches Anthropic's example `Workspace` object. The engineer then fills the sheet like this.

| Inventory question | Field | Example value |
|---|---|---|
| Object type | `type` | `"workspace"` |
| Workspace ID | `id` | `wrkspc_01AbCdEfGhJkLmNpQrStUvWx` |
| Environment tag | `tags.env` | `"prod"` |
| Team tag | `tags.team` | `"platform"` |
| Color | `display_color` | `"#6C5BB9"` |
| Created | `created_at` | `"2024-10-30T23:58:27.427722Z"` |
| Archived | `archived_at` | `"2024-11-01T23:59:27.427722Z"` |

In that example `tags` is an object of string keys and string values, `display_color` is a hex color, and the last two rows are timestamps.

The geography columns come from the nested `data_residency` object. Its `allowed_inference_geos` is `"unrestricted"`, its `default_inference_geo` is `"global"`, and its `workspace_geo` is `"us"` in the sample.

While copying IDs, the engineer uses their shapes to keep the columns straight. In the example, a value beginning with `wrkspc_` is the Workspace `id`, one beginning with `ekey_` is the `external_key_id`, and one beginning with `uprof_` is the `user_profile_id`. The UUID-style string `f8a7b6c5-4d3e-4f1a-8b9c-0d1e2f3a4b5c` goes under `compartment_id`.